Department chargebacks at a hospital supplier are matched by work email, so the developer assumed that Claude Enterprise cost data would need a directory lookup to turn IDs into addresses.

Rows from the cost endpoint of the Usage and Cost Analytics API already include the address when grouped by actor (the member). Each row contains `group.actor.user_id`, `group.actor.email_address` and `cost.amount`. In the Python SDK, with a key that has `read:analytics`:

```python
import anthropic

client = anthropic.Anthropic()

cost_rows = client.beta.organization.analytics.cost.list(
    starting_at="2026-06-01T00:00:00Z",
    actor_types=["user_actor"],
    group_by=["actor"],
    limit=1000,
)

for cost_row in cost_rows:
    actor = cost_row.group.actor
    if actor is not None and actor.type == "user_actor":
        print(actor.email_address, cost_row.cost.amount, cost_row.cost.currency)
```

`cost.amount` is the member's spend in minor units, such as cents, of the row's `cost.currency`, so read the two together before charging a department.